`ip_allowlist_too_many_ranges`, `ip_allowlist_too_many_changes` and `ip_allowlist_range_too_broad` are the 400 error codes that enforce size limits on the Claude Admin API's IP allowlist endpoints (beta). The first means the list would grow past 1,000 ranges. The second means one request adds and removes more than 450 ranges in total. The third means an added range is broader than `/8` for IPv4 or `/32` for IPv6, and the `ip_range` field names the range to split into narrower ones. Existing ranges or lists that already exceed these limits are allowed to remain.